**Estimating history size from turn count**

An aquarium's water-quality agent has taken readings in one continuous session and has now passed 30,000 turns. Before upgrading self-hosted Claude Managed Agents from 0.16.0, the operator wants to know whether that history is a risk.

A rough estimate says yes. About 140 MB of events accumulate per 10,000 turns, which puts this session near 420 MB. A session with hundreds of megabytes of events can end permanently after an upgrade from 0.16.0 or earlier unless the deployment is prepared for it.

Preparation has two parts. Raise `limits.max_event_read_bytes` past the size of the session's events, here to more than roughly 420 MB, and add server memory. When several sessions are that large, size the limit by the biggest one.